The "Benchmark" tab is one of two tabs in the eval viewer of Anthropic's skill-creator skill, published in the claude-plugins-official repository; the other is "Outputs". It holds the stats summary for a round of test runs: pass rates, timing and token usage for each configuration. The tab also includes per-eval breakdowns and analyst observations alongside those summary figures.